# How to write a Tier 7 export request in Claude for Manufacturing

In Anthropic's Claude for Manufacturing plugin, the `custom-connector` skill uses a seven-tier access ladder to choose how to reach a plant system. Tier 7 is the scheduled export contract, in which the customer's IT maintains a recurring file export. What Claude delivers at this tier is a specification, and the standard it must meet is that the customer's IT can implement it without a follow-up call.

1. **List the exact fields.** Give each one its type and its units.
2. **Fix the file's shape.** State the file format, the encoding and the delimiter.
3. **Say what the file is called and where it goes.** Set the naming convention and the landing path in the M365 folder.
4. **Set the timing.** State the cadence and the time window that each file covers.
5. **Handle exceptions.** Describe what to do about late or corrected records.
6. **Name the owner as a role.** Write something like "your ERP administrator", even when nobody yet knows who that person is. A spec with a blank owner line leaves no one to call when the folder stops getting newer.

The last step answers a known weakness of this tier, which is that scheduled exports stop running silently. The same weakness explains why the freshness check in the plugin's `data-consolidate` skill is mandatory rather than nice-to-have.